Consider an agent that should begin work at set times and run its built-in tools in your AWS account, using the Claude Managed Agents beta on Amazon Bedrock. Starting sessions on a schedule is something Amazon EventBridge Scheduler can do. Running the built-in tools in your account, with a separate container for each session, is the role of Amazon Bedrock AgentCore Runtime.